**`["code_execution_20260120"]` as the only allowed caller**

`["code_execution_20260120"]`, set as a tool's `allowed_callers` on the Claude API, guides a supporting model such as `claude-opus-5-6` to call that tool only from within code execution, the container where its scripts run. The setting is guidance. The API places no hard block on direct calls, and the value must not be relied on as a security boundary. Your client should be able to process a direct `tool_use` block for any tool it defines, including tools configured like this:

```json
"allowed_callers": ["code_execution_20260120"]
```